The **Tracked branch or tag** field on a plugin's **Settings** tab, in the developer portal for Anthropic's directory (claude.ai/directory/manage), sets where the directory checks for new versions of the plugin. Edit it and select **Save**, and the directory scans the newest commit at the new location as a new version. A version that is already live stays up, but a publish request that is still waiting gets canceled. The field can't be changed while the plugin is with a reviewer.